**Design note: the columns of an eval report for a Claude application**

An eval of an app built on the Claude API yields a quality score from its grader. It also yields side-channel metrics, the operational numbers such as latency, cost and output tokens that the app's owner chose to track. This note explains how to lay the two out.

*Coverage.* The chosen side-channel metrics are recorded on every case, whether quality is graded by a programmatic check, a judge model or a person.

*Separation.* Each metric gets its own column next to the quality score. None is folded into that score.

*Order.* Absolute values come first and relative changes second:

```text
19.8 s/turn, $0.031/call, 480 output tokens
33% faster than baseline
```

The absolute figure is what people feel in production. "33% faster" alone leaves open whether a turn takes 2 s or 20 s.

*Tradeoffs.* Some quality criteria are really a balance between two goals, as in "shorter is better, but not at the cost of completeness". These are better reported as a continuous measure than as a hard pass/fail cutoff. A continuous number can be thresholded afterward, while a binary grade has already discarded the shape of the tradeoff.

*Mixed input sets.* If the cases include both positives (where the thing being detected is present) and negatives (where it is absent), accuracy alone is not enough. The report should carry precision, recall and specificity, the metrics that come from a confusion matrix.